**The "You should know" mod in Claude Code hasn't shown me a single note all session. How can I tell whether it's doing anything?**

Turn on its debug display. With Claude Code v2.1.287 or later, set `CLAUDE_CODE_YOU_SHOULD_KNOW_DEBUG` to `1`:

```bash
export CLAUDE_CODE_YOU_SHOULD_KNOW_DEBUG=1
claude
```

Claude Code then shows, above the prompt, one line for each of the last three checks that the You should know mod made in this session. The display exists for your situation: when no notes appear, those lines confirm that the mod is checking.